Core Maintainer approval, given under the Model Context Protocol (MCP) governance decision process, is required to shorten a specification feature's deprecation window. Where the approval is recorded depends on timing. It goes in the deprecation SEP (Specification Enhancement Proposal), or, if the security risk surfaces after that SEP is already Final, in a short expedited-removal SEP that references the earlier one. Shortening is available only for an active security risk, and at least ninety days must remain between deprecation and earliest removal.